When several people record decisions in one running log, the entries need to look alike regardless of who wrote them up. That takes a common entry format, common sign-off rules and an agreed log location. In Claude Cowork, all three travel inside a custom skill, so the way to keep the log uniform is to share that skill, such as /decision-log, with your teammates.